# Pull request description: restrict agents to vendor documentation

**Target:** the YAML settings file of our self-hosted Claude Managed Agents server.

**Change:** add `web_tools.allowed_domains` with one entry, `example.com`, and apply it.

**Why one entry is enough.** Our agents read `docs.example.com` and `status.example.com`. An allowed domain brings its subdomains with it, so `example.com` covers both. The limit is server-wide: every agent is confined to the listed domain and its subdomains.

**Side effect: this turns on `web_search` and `web_fetch`.** The file has no `enabled: true` under `web_tools:` today. That line is one way to switch the web tools on. The other is adding `web_tools.allowed_domains`, `web_tools.blocked_domains` or `web_tools.max_content_tokens`, which is what this change does. Once it is applied, search queries and fetched URLs can take session text to our inference provider's search service and to the sites that get read.

**What I left out.** A reviewer suggested also adding `web_tools.blocked_domains`. The server takes an allowlist or a blocklist, and the two can't be combined.

**What this doesn't do.** It doesn't hold back search queries. Each one goes to the search service under either kind of domain list.

**Effect on agents.** New or edited agents that list a domain outside the allowlist will be refused when someone tries to save them. One existing agent lists `example.org`, which conflicts with the new limit. It must be updated before sessions are started with it, and I have asked its owner to do so.